To run your own commands next to a Claude Code session in the Claude desktop app, press Control together with the backtick key (``Ctrl+` ``), and a terminal opens. To look at a file, click its path. If the screen arrangement doesn't suit you, rearrange it by dragging. The five draggable pieces of the Claude Code Desktop workspace are its panes: chat, diff, terminal, file, and browser.